**In anthropics/claude-code-playground, launch demos are grouped by model first, not by demo name, right?**

Right. The `launch-demos/` directory of anthropics/claude-code-playground, which collects demos shown at model launches, puts the model at the first level and the individual demo beneath it. The path pattern is:

```
launch-demos/<model>/<demo-name>/
```

To find a particular demo, open the folder for the model it was shown with, then the subfolder that carries the demo's name. All the demos filed for one model therefore sit together under that model's folder, each with the exact prompt and setup needed to reproduce it.